Four app patterns cover the mobile meeting use cases sketched for developers working with the Zoom Meeting SDK in React Native: customers attending meetings from a mobile app, operators hosting sessions from mobile, a kiosk with a controlled join flow, and support or field workers joining calls. These four appear as the high-level scenarios in the partner-built Zoom plugin, found in the anthropics/knowledge-work-plugins GitHub repository at `partner-built/zoom-plugin/skills/meeting-sdk/react-native/concepts/high-level-scenarios.md`.